**Q: Hi! My shared request helper always ends the conversation with a partial assistant message like "Summary:" and adds `temperature`. Is any of that a problem on Claude Mythos 5.2?**

Both parts should change. Writing the start of the assistant's reply yourself is called prefill, and it returns a 400 error on Claude Mythos 5.2 and Claude Fable 5.2, just as on Claude Fable 5.1. Move the intent into the system prompt, for example by instructing the model to begin its reply with "Summary:".

As for sampling parameters, leave out `temperature`, `top_p`, and `top_k` on both models, because some values return a 400 error. Claude Fable 5.1 has the same guidance. Have your helper skip all three whenever it targets `claude-fable-5-2` or `claude-mythos-5-2`.